**All checks pass, yet cosign still finds no signature**

Suppose cosign is at version 3 or later, you used the public `us-docker.pkg.dev` address, the digest agrees with the MCP tunnel releases list, and verification still prints `no signatures found`. Stop there, because a Claude Enterprise MCP tunnel chart or image that fails verification must not be installed or run. The same stop applies to an unfamiliar error, meaning anything other than that message or `tuf refresh failed`. In both cases the next step is to contact your Anthropic account team.